**Names with spaces and fallback suggestions in Claude Code**

Some providers use model IDs of their own, and on those Claude Code may point to the provider's ID for a fallback model with the words `Try '...' instead`. The suggestion is an optional addition to the `Model '...' not found` message. One way to get that message is to run `/model <name>` with text that could never be a model ID, such as a name that has spaces in it.